**I heard Anthropic launched three brand-new finance products with Claude Opus 4.6. Is that right?**

Not quite: one product was new and two were updates. On February 5, 2026, alongside Claude Opus 4.6, Anthropic released Claude in PowerPoint as a research preview in beta, for natively building and iterating on decks and presentations. The two existing products it updated were Cowork and Claude in Excel. According to Anthropic, Cowork began delivering more polished outputs on the first pass, such as financial models and presentations. Claude in Excel became better at long-running tasks, with Claude Opus 4.6 staying focused and accurate as financial models grow more complex.